A developer working on the Claude Agent SDK for Python may want one end-to-end test, only the tests marked e2e, or the whole suite, and pytest covers all three cases. For a single test, the path and the test name are passed together:

```bash
python -m pytest e2e-tests/test_mcp_calculator.py::test_basic_addition -v
```

To select by marker, the option `-m e2e` is added to the directory-wide command:

```bash
python -m pytest e2e-tests/ -v -m e2e
```

Dropping the marker option leaves the command for everything, `python -m pytest e2e-tests/ -v`.